# Forum thread: "How long do I wait before submitting my connector?"

**Question.** We're adding sign-up from your connector, the beta feature where Claude shows **Continue with Claude** to people who add our connector. I can't submit the connector for review in the Claude Console. A colleague at another company said that she just waited and then tried again. Our Console organization uses a customer-managed encryption key, in case that matters. How long should I wait?

**Accepted answer.** The key matters, and waiting is the fix for a different problem. A connector review request can be stopped or canceled in two cases. One originates in the OAuth app that your live server uses, and the other originates in your Console organization.

Your colleague's story matches the app case. There, a change to the OAuth app starts a review of the app, and that cancels the open connector request. The remedy is to hold off until the app's review is over, then request the connector review again.

Yours is the organization case. With a customer-managed encryption key, the Console doesn't let you submit connectors. Contact Anthropic support instead.

**Reply from another developer.** Our organization has zero data retention and no customer-managed key. Does the same apply to us?

**Answer.** Yes. Zero data retention is also a data setting that rules out Console submission, so Anthropic support is your route too. HIPAA readiness is another example of such a setting.

To tell the cases apart, ask whether an open request existed and an app change then started a review. If so, request again when that review ends. If a data setting applies to the organization, go to support.